**Claude Code 0.2.125: Bedrock ARNs and request logging**

Claude Code 0.2.125 (May 21, 2025) contained a breaking change for Bedrock users. A Bedrock ARN (Amazon Resource Name) passed to `ANTHROPIC_MODEL` or `ANTHROPIC_SMALL_FAST_MODEL` was no longer supposed to contain an escaped slash, so users had to write `/` instead of `%2F`. This version also removed `DEBUG=true`. Its replacement, which logged all requests, was:

```bash
ANTHROPIC_LOG=debug
```